**Code review: an embedding helper for Vertex AI (Python, Google GenAI SDK)**

This helper creates text embeddings, the lists of numbers that represent a text's meaning, for a retrieval-augmented generation (RAG) system that uses Claude.

```python
from google import genai

client = genai.Client(
    project="YOUR_PROJECT_ID",
    location="global",
    vertexai=True
)

def generate_embedding(text):
    response = client.models.embed_content(
        model="text-embedding-005",
        contents=text
    )
    # the first number is how happy the text is
    return [e.values for e in response.embeddings]
```

**Dependency.** The import `from google import genai` comes from the Google GenAI SDK. The setup instructions should include `pip install google-genai`.

**Client.** The call to `genai.Client` with `project`, `location="global"` and `vertexai=True` matches the setup in the Claude Academy course on Claude with Google Cloud's Vertex AI. The placeholder `YOUR_PROJECT_ID` still needs a real project ID.

**Missing check.** The `client.models.embed_content` call is correct, and the list comprehension returns the floating-point values that carry the text's semantic meaning. The function does not handle a response without embeddings, though. The course's version returns an empty list in that case, so add these lines before the final `return`:

```python
    if not response.embeddings:
        return []
```

**Misleading comment.** Delete the comment about happiness. Every number in an embedding scores some quality of the input text, but what a particular number measures is unknown. The embedding model picks up those features in training without labels that people can interpret. A phrase such as "how happy the text is" serves only as a conceptual illustration.